A plant nursery's inventory helper always makes exactly two calls to Claude: one to get a shell command and one to send back its output. Longer jobs end half done.

With the Claude API's bash tool, the response's `stop_reason` decides when to stop. While it is `tool_use`, the application runs the command and continues the same conversation, keeping the tool in `tools`. In Python:

```python
response = client.messages.create(
    model="claude-opus-5-6",
    max_tokens=1024,
    tools=[{"type": "bash_20250124", "name": "bash"}],
    messages=[
        {"role": "user", "content": "List all Python files in the current directory."},
        {"role": "assistant", "content": [{
            "type": "tool_use",
            "id": "toolu_01A09q90qw90lq917835lq9",
            "name": "bash",
            "input": {"command": "ls *.py"},
        }]},
        {"role": "user", "content": [{
            "type": "tool_result",
            "tool_use_id": "toolu_01A09q90qw90lq917835lq9",
            "content": "analysis.py\nprocess_data.py\n",
        }]},
    ],
)
```

The `tool_result` sits in a `user` message directly after the assistant's `tool_use` message. Claude then requests another command in the same session or completes its answer, so the helper should check `stop_reason` after each response and repeat as needed.